The triage-nda skill in Anthropic's legal plugin names further single triggers for RED, its class for non-disclosure agreements with significant issues. These are an overbroad definition that could capture public information or independently developed materials; a broad residuals clause that effectively creates a license to use confidential information; an IP assignment or license grant hidden in the NDA; liquidated damages or penalty provisions; audit rights without reasonable scope or notice requirements; and a highly unfavorable jurisdiction combined with mandatory arbitration.